A `ConflictException` from `aws bedrock put-project-data-retention-storage` has a specific meaning during Enterprise Frontier Safeguards (EFS) onboarding on Amazon Bedrock: Anthropic's approval hasn't reached AWS yet. The command is the one that a platform (a company serving Claude to its own end customers) uses to save a bucket and key on an end customer's Bedrock project. The fix is to wait a few minutes and run the command again.